**How Java SDK v3 signals a missing file name or request body**

A value that isn't there used to arrive as `null` from many getters of the Anthropic Java SDK. From v3, released for Claude API version `2026-10-21`, absence is an empty `Optional`, so a `!= null` test has to be rewritten. For a resource file whose name may be missing, the v3 form is:

```java
Optional<String> filename = file.filename();
if (filename.isPresent()) {}
```

Here `file` is an `McpResourceFile`. Apply the same rewrite wherever code calls `McpResourceFile.mimeType()`, `HttpRequest.body()`, or `CredentialSource.detail()`.